**What happens to the agent's turn if an advisor call dies in Managed Agents? And can I cancel just the advisor?**

The turn survives. In Claude Managed Agents (beta), a consultation with the advisor model that fails or gets interrupted never causes the agent's turn to fail. The agent receives a generic notice that the consultation failed and continues.

You can cancel the advisor alone. Every consultation has its own thread, named `anthropic.advisor`, and the scope of `user.interrupt` determines the result:

- **Session-level:** an interrupt sent during the consultation terminates the advisor thread, and no advice is delivered.
- **Thread-level:** an interrupt carrying the advisor thread's `session_thread_id` abandons that consultation and nothing else.

Use the second form for a targeted cancel. Advisor models are not supported on Amazon Bedrock.